About one kilometer is the default rounding applied to the location that a custom widget in Claude for iOS receives (custom widgets are a beta feature for Pro, Max, and Ultra plans). Claude and any sites the user allowed can be sent that location, including when the Claude app is closed. The iOS location request comes up a single time for Claude widgets and can show on one that has no use for location. For the unrounded position, go to the widget's page and turn on Exact location.